`"encrypted_code_execution_result"` is a `b.Content.Type` value on a `CodeExecutionToolResultBlock` in the Anthropic Go SDK, and it means that the code execution result has no readable stdout. A Go handler skips `b.Content.Stdout` for it and reads only the exit code in `b.Content.ReturnCode`, the error output in `b.Content.Stderr`, and the generated files in `b.Content.Content`.

```go
if b.Content.Type == "encrypted_code_execution_result" {
    fmt.Println("encrypted output, exit:", b.Content.ReturnCode, "stderr:", b.Content.Stderr)
    for _, output := range b.Content.Content {
        fileIDs = append(fileIDs, output.FileID)
    }
}
```